Level 2 of an Agent Skill, labeled Instructions, is everything in the main body of the Skill's `SKILL.md` file. An Agent Skill is a directory that gives Claude domain-specific expertise on Claude Platform, and this level carries its procedural knowledge: workflows, best practices and guidance. The text is absent from the context window at startup. Once a request matches the Skill's `description`, Claude reads `SKILL.md` from the filesystem with bash, and only at that point does the body become part of the context.